**Is there a quicker way to get files into Claude than clicking through the plus menu every time?**

Yes, there are two shortcuts. You can drag files and drop them directly into the Claude chat window, which skips the "+" button, the "Add files or photos" menu entry and the file picker. For images, you can also copy the picture and paste it into Claude from your clipboard. That helps with something like a chart you just copied, since you don't have to save it and then browse for it. The "+" menu remains available whenever you prefer selecting files from your device.